**Sandbox clients for self-hosted sandboxes**

Self-hosted sandboxes in Claude Managed Agents, the environments where an agent executes tools under the customer's controls, are not tied to one sandbox client. A customer can bring any client it wants. It can also start with one of four supported providers that Anthropic listed on May 19, 2026: Cloudflare, Daytona, Modal or Vercel. These managed providers handle the compute and isolation for the customer.